**What actually happens, step by step, when I run a Claude Code skill that has `context: fork` in its frontmatter?**

Four things happen in order. Claude Code first creates a new, isolated context. It then hands a subagent the body of the skill as its prompt, so the instructions you wrote in `SKILL.md` are the job it receives. Third, the skill's `agent` field decides the execution environment, meaning which model, tools and permissions the subagent works with. Finally, once the subagent is done, it summarizes what it found and sends that summary back to your main conversation. The subagent starts without your conversation history, so a forked skill needs an explicit, self-contained task to produce anything useful.